**Lower effort versus thinking off on the Claude API: how do they differ for latency, and what should I measure?**

Both apply when thinking makes up most of the output. Lowering effort reduces the wait, and where turns differ you can apply it per message, keeping higher effort for the hard turns. Turning thinking off entirely is the steepest trade. Neither is a neutral setting, since each gives up capability directly in exchange for time.

Measure two things about the wait: the typical case and the slow tail, meaning the slowest tasks in the run. Check each one separately, and run your eval alongside the timing so that you can see what the lost capability did to quality.